**An error for one read, an empty response for another**

Seeing a 404 on one flagged message and a response without content on another doesn't necessarily mean two separate problems. On Claude Models on Google Cloud (Anthropic managed) and Claude Platform on AWS, the Safety Cases API can answer a message read in either of those ways for the same underlying reason: the message has no stored copy.